Tomás, a data engineer, installed a teammate's Claude Code plugin and can't find the commands it was supposed to add. The session printed no complaint, and the **Errors** tab shows nothing, so he has no clue where to look.

One cause stays silent in both places. If the plugin's `commands` directory exists but has no `.md` files and no `SKILL.md` in a subdirectory, Claude Code records `Warning: No commands found in plugin <name> custom directory` only in its debug log. Tomás should start Claude Code with debug logging:

```shell
claude --debug
```

He then opens `~/.claude/debug/<session-id>.txt` and searches for the warning, which is written when the plugin loads and names the path. The plugin's author fixes it by adding the command files or removing the path from the manifest.